Mid-run grader drift is a problem that can appear while hill-climbing a Claude-powered app on an eval, even when that eval was proven trustworthy before the loop began. It comes from a rubric that is subtly wrong for one feature, or from a canonical answer that has gone stale. Drift of this kind does not announce itself as an implausible jump in the score. Its symptom is one feature whose results won't move no matter what content is added.